**Q: When PR Steward fixes a bot's pull request, it can only push to that pull request's branch, correct?**

No, its reach is wider. A PR Steward session can push to any branch in the repository that GitHub lets the Claude GitHub App push to. Branch rules in GitHub are how you narrow that.

Before you list a bot in `.claude/skills/steward/SKILL.md`, add branch rules to the default branch and to your release branches. Then check each ruleset's bypass list. The Claude GitHub App has to stay off those lists, and if PR Steward runs in a self-hosted environment, the git identity of that environment's runner has to stay off them too.